A student in a consumer protection clinic is drafting a letter for a client tonight. A statute number from her AI-generated research plan looks right, and she wonders whether she can drop it in.

She has a check to do first. The roadmap produced by the research-start skill, in the legal-clinic plugin of Anthropic's claude-for-legal repository, carries a notice headed "Cite verification — required before use." It states that the citations were generated by an AI model and have not been verified.

The notice also says what to do. Before relying on any case, statute or rule, or including it in client work, she must run it through Westlaw, CourtListener or her clinic's research platform. She is checking two things: accuracy and current good-law status. Unverified citations are to be flagged to her supervisor.